**Comparing one wallet's assets between TRES and DeBank**

Checking a single wallet means reading, for every regular token, its symbol, chain, amount in TRES Finance (with fiat), amount in DeBank (with fiat), percentage delta (with fiat delta) and status badge. DeFi position assets are kept apart in a purple-themed box above that table, marked by a purple dot, a protocol label and dual status badges. Together these make up the per-wallet card in the report of tres-asset-balance-validation, a TRES Finance plugin skill for Claude Code.